# Three account traits that alter the HIPAA readiness path on Claude Platform on AWS

The usual route to HIPAA readiness on Claude Platform on AWS is short. An organization with an active private offer has someone with the Admin role open the **HIPAA compliance** card in the Claude Console and accept Anthropic's Business Associate Agreement (BAA). Anthropic then emails a record of acceptance to the address given during account setup. The result is permanent, and administrators have no way to disable it. Three traits of an account change parts of this route.

**A Zero Data Retention (ZDR) arrangement changes where it happens.** The Console path requires an organization without ZDR. One that has ZDR sets up a separate organization in another AWS account and obtains an active private offer for it too. HIPAA readiness applies to an organization as a whole, and having it in a different Anthropic organization confers nothing on this one.

**A customer-managed encryption key changes how the record is obtained.** One workspace with such a key is enough for Anthropic possibly not to send the email. The BAA can be downloaded from the card after acceptance instead.

**A public email provider changes who can be copied.** Normally the administrator may name one extra recipient for the record, provided the address is entered before accepting and shares the setup address's domain. When the setup address belongs to a public email provider, that option is unavailable.